**Team style guide entry: accessing the Claude API error type**

*Rule 1: compare against the API's type names, never against message text.* In the Claude API SDKs, the errors raised for HTTP error responses (the `APIStatusError` subclasses) report an error type string. That string is the name that the API itself gives the error, for example `"authentication_error"`, `"overloaded_error"`, `"invalid_request_error"` or `"rate_limit_error"`. String matching on the error message is not accepted in review.

*Rule 2: use the accessor that the language provides.* Services in this repository are written in several languages, and copied snippets often carry the wrong syntax across.

- Java calls a method: `.errorType()`.
- Go calls a method: `.Type()`.
- Python, TypeScript, Ruby and PHP read a property named `.type`.

The two method names differ from each other, so a Java handler must not borrow Go's `.Type()`, and a Go handler must not borrow Java's `.errorType()`. Both need the parentheses, whereas the four property languages have nothing to call.

*Rule 3: when a comment pairs a type name with a status code, get the pair right.* Reviewers check two pairs in particular:

| Type name | HTTP status | Usual cause |
|---|---|---|
| `"billing_error"` | 402 | Billing or payment problem |
| `"permission_error"` | 403 | Not allowed for this credential |

A branch labeled "403" that tests for `"billing_error"` is a bug, and so is a branch labeled "402" that tests for `"permission_error"`. Both errors are non-retryable, so neither branch should resend the request.